**Q: Our HubSpot portal is only a few weeks old and has no tickets. My understanding is that the review-reputation skill in Anthropic's Small Business plugin won't call that an error. Correct?**

Correct. From HubSpot, the skill fetches open and recently closed tickets, plus any feedback submissions. It treats zero tickets as a legitimate state for a new or small portal, so Claude is told to record the result and move on:

```
HubSpot tickets: 0
```

An empty result is not reported as a fault. The review-reputation skill flags a HubSpot connector problem only when authentication itself fails.